A spreadsheet at an edtech curriculum-research company applies the savings seen for a solo agent to its lead-with-helpers version. That overstates the benefit. Anthropic added a time-matters sentence and an elapsed-time clock such as `[elapsed 252s]` to a Claude Opus 5.5 team at `medium` effort on the Claude API, and the gain was smaller than for a single agent.

On the typical task in DRACO, a deep-research benchmark, the team took 17% less time at 20% lower cost and scored 1.6 points lower; the single agent's time had dropped 47%. On the typical Humanity's Last Exam question, the team's time moved by 3% or less, with no clear score change. Even without the changes, the team took about half the single agent's time on the typical DRACO task and scored 3.3 points lower. Its lead rarely started helpers.